**Q: What is the research platform in the pre-meeting workflow, and who reads it?**

In the /pre-meeting skill of Claude for Financial Advisors, the research platform is source 9, with Capital Group as the example. It holds an asset manager's published research, which is read for a topic and never for the household. Only the `claude-for-financial-advisors:research-read` subagent reads it, never the main agent and never a `source-extract`. The subagent is handed the topics and the platform's tool names and nothing about the client. It writes each topic's findings, citations and links, and the main agent places what comes back. This read does not wait on the portfolio save to the analytics platform (source 8).